Over three winters, the help assistant for a ski resort collected forty rules. Each one patched a mistake by an earlier model: always restate the question, never exceed four sentences, list lift names alphabetically. The developer is switching to Claude Fable 5 and plans to paste the prompt over untouched, since every rule once solved something.

Refactoring existing prompts and skills is one of the recommended scaffolding changes for Claude Fable 5, where scaffolding means the instructions, tools, and guardrails around the model. Material written for prior models is often too prescriptive for Claude Fable 5 and can lower the quality of its output.

The test for each rule is default performance. The developer can run real guest questions with a rule and without it. When Claude Fable 5 answers better without the older instruction, that instruction is a candidate for removal.